A platform administrator, Grace, is standardizing her team's editor setup and wants to control how Claude picks up interrupted conversations. She adds some variables beginning with `CLAUDE_CODE_RESUME_` to the environment VS Code launches in. Nothing changes. She moves them into the `environmentVariables` setting and still sees no difference.

Her configuration isn't mistyped. In the Claude Code VS Code extension, variables that start with `CLAUDE_CODE_RESUME_` have no effect in the chat panel, whether they are set in VS Code's environment or in the `environmentVariables` setting.

For the case of a window reload, the extension has its own control. By default Claude continues, with some exceptions, a step that a reload interrupted within the last hour, and unchecking the `continueAfterReload` setting makes Claude wait for the user.